**Why not let Claude drive your everyday browser profile?**

An everyday profile may hold credentials, and the machine it lives on can often reach sensitive files and internal networks. An automated browser that reads untrusted pages should have none of these. The recommended setup is a dedicated virtual machine or container, minimal privileges, a fresh credential-free profile, and no route to sensitive filesystems or internal networks. It covers the browser, the executor code that carries out Claude's calls, and every tool running next to them. These precautions belong to any deployment of the Claude API's browser use tool, `browser_toolset_20260801`.